**Claude behind Microsoft.Extensions.AI in .NET**

Tenants of an apartment-management company report leaks and broken heaters to a chat assistant, which calls the company's own C# functions to open work orders. The whole assistant is coded against Microsoft.Extensions.AI. Trying Claude, the team assumes, means writing an adapter class by hand or rebuilding the function-calling part.

The official Anthropic SDK for C# already covers this case. It supports integration with `IChatClient`, the chat interface from Microsoft.Extensions.AI, and that support includes function invocation. The maintenance assistant can reach Claude through the interface that it is built around, and function invocation is the capability its work-order functions rely on.

This integration is one of several routes in the Anthropic C# SDK. Tool use is also supported via the Messages API, and a beta `BetaToolRunner` provides automatic tool execution loops.